Late in a build, a contractor porting a conferencing kiosk to Linux reaches the link step and is unsure which libraries his Qt program must be tied to. The Linux Qt example in the partner-built Zoom plugin (anthropics/knowledge-work-plugins) spells it out for its executable, `VideoSDKQtDemo`. A single `target_link_libraries` call names four things: `Qt6::Core` and `Qt6::Widgets` for the interface, `${ALSA_LIBRARIES}` for audio, and the native Zoom SDK shared library, `libvideosdk.so`. That last library is referenced by path, from the `lib` folder under the CMake source directory, which is where the example project keeps its SDK libraries.

```cmake
add_executable(VideoSDKQtDemo ${SOURCES})

target_link_libraries(VideoSDKQtDemo
    Qt6::Core Qt6::Widgets
    ${ALSA_LIBRARIES}
    ${CMAKE_SOURCE_DIR}/lib/libvideosdk.so
)
```